**Worked example: reviewing usage and settings in Claude Code from the keyboard**

A developer wants to see how much of their plan recent work consumed, then adjust a setting. Every key in this walkthrough is a default from the `Settings` keybinding context of Claude Code.

They run `/usage`, and the usage data fails to load. Pressing R triggers `settings:retry`, which retries loading usage data after an error. Once the plan breakdown appears, D (`settings:periodDay`) shows the last 24 hours. To compare against a longer span, they press W (`settings:periodWeek`), and the breakdown changes to the last 7 days.

The `/usage` footer now offers a fix. Because their installation is v2.1.305 or later, F runs `settings:fixUsage`, which sends the session the `/usage` recommendations that Claude Code can apply. Both conditions matter: the action needs that version, and it applies when the footer offers a fix.

Next they open `/skills` to compare skills by token count. T runs `settings:sortByTokens`, a toggle for sorting the `/skills` list by token count.

Finally they go to the settings menu. The / key (`settings:search`) enters search mode, which they use to reach the entry they want. With the setting selected, Enter or Space runs `select:accept`, which changes the setting or opens its submenu.

They then reconsider and press Escape, expecting to cancel. The panel closes, but the new value stays. In `Settings`, Escape is bound to `confirm:no`, an action reused from the `Confirmation` context with different behavior: each change applies as soon as it is made, so Escape closes the panel with the changes saved and declines nothing. To restore the earlier value, the developer changes the setting back.